"Which code is this agent working on, and where does it sit?" Mei, a mobile developer, asked after a nightly agent left notes that seemed to describe a different project from hers.

The answer is in the `anthropic_beta_deployments` data source of the Anthropic Terraform provider, which returns Claude Managed Agents deployments and the resources attached to their sessions. A repository appears as `items.resources.github_repository`, with three read-only attributes:

- `url` is the GitHub URL of the repository.
- `mount_path` is the mount path in the container. It defaults to `/workspace/<repo-name>`.
- `checkout` is the branch or commit to check out. It defaults to the repository's default branch.

Mei confirms the project from `url`, finds its directory from `mount_path`, and checks `checkout`. When no branch or commit was chosen, the sessions get the repository's default branch.